# Review notes on a Security posture reconciliation job

These comments concern a proposed design for a job that calls the Compliance API's Security posture endpoint daily and compares the results with attestation activities that a SIEM stores from the Activity Feed. A placeholder, in this check, is a record standing in for what one source lacks.

**1. The design opens a review for each row 10 mismatch on day one.** Row 10 is an attestation in the response with no matching stored activity. Suppose `oauth_conditional_access` has nothing stored and shows `state` `review_due` on the first run. The verdict is Look into, but the placeholder goes in immediately without review. On the second run, that placeholder against an unchanged response lands in row 5, Expected, and the job acts one time on `review_due`.

**2. The design closes a row 10 placeholder the first time the attestation is absent.** Closing takes two runs in a row. The closure is then flagged for review unless both runs show `descriptive`, or a newer stored activity or an unresolved row 10 mismatch for the control accounts for it. A returning attestation reopens the existing placeholder instead of creating another.

**3. The design drops an organization after repeated 404s.** For an organization that once returned a 200, the job should keep calling, resolve its placeholders and open mismatches without review, and reopen them on a later 200. A person steps in once: ask someone with Security posture page access whether the page was turned off, and otherwise contact the Anthropic representative. Deletion of the organization, or the end of access, Security posture, or the endpoint, are possible causes.

**4. The report claims to find every missing activity.** It cannot find one for an attestation that the response omits on an automatic control, where the only sign, if any, is a `failed` status resembling the automatic check's own.